**Can I use `exclude_deleted_users` on a per-model report, so that deleted accounts don't count toward the totals?**

Only if the request also groups by actor, the identity behind each request. In the Usage and Cost Analytics API (beta), `exclude_deleted_users` requires `group_by[]=actor`; send it with `group_by[]=model` alone and you get a 400 error. You can group by `actor` and `model` together and then sum the rows per model yourself.

Its effect is narrow. It drops a row only when that row's `actor` is a user with `deleted: true`. Rows for other identities stay, and so do rows with `actor: null`, which hold unattributed usage.